Diego's language-coaching service keeps one container of agent memories per learner. He wants to tag each one with the learner it belongs to, purely for his own bookkeeping.

The `anthropic_beta_memory_store` resource in the Anthropic Terraform provider has an optional `metadata` argument for this. It is a Map of String holding key-value pairs for the owner's own use, such as the end user that the memory store belongs to. The agent doesn't see these pairs, unlike `description`, which is included in the agent's system prompt when the store is attached.

Diego has three limits to stay within. A store has at most 16 pairs, each key is 1 to 64 characters long, and each value is at most 512 characters.